# Decision Guide: Which Claude Tool Fits a Nonprofit's Task?

Anthropic's Claude for Nonprofits program presents several ways to use Claude. The task and the place where the work happens point to the right one.

**If the work lives in Excel, Word or PowerPoint,** use Claude for Microsoft 365. Turning a program budget into a board deck is one of Anthropic's examples.

**If the team collaborates in Docs, Sheets and Slides,** choose Claude for Google Workspace, which can help with building grant budgets, drafting appeals and updating board slides.

**If the work spans systems already in use,** connect Claude to them. A team can work in one place across Salesforce, its productivity suite, and nonprofit-specific plugins like Blackbaud, Benevity and Candid.

**If Claude needs the organization's context,** turn to the "knowing your organization" skills in the Claude for Nonprofits plugin, the pre-installed set of skills and integrations for verified nonprofits. They cover a map of where records live, a voice guide, and answers drawn from the organization's AI policy.

**If the job is outreach,** the same plugin's marketing skills handle campaign planning, content review and decks.

**If a data or tech team has technical work,** Claude Code can be used to clean up datasets, update older systems or build dashboards. Anthropic says that developers at Code the Dream and Direct Relief use this coding tool.

**If the goal is a new tool or service for the people served,** build it on the Claude Platform. Anthropic's examples are a curriculum coach for teachers and round-the-clock support for patients.